# Decision guide: planning for the time a Claude async tool call is running

On the Messages API, async tools let your application mark a slow custom tool call as `running` and supply the outcome later. Claude Opus 4.8 and newer models support them, with no beta header of their own. Using `claude-sonnet-5-6` as the example, here are the choices to settle for the period between the two results.

**What if the model is idle?** Give it the wait tool, which it calls when a pending result is the only thing left:

```json
{ "type": "wait_20261101", "name": "wait", "max_wait_seconds": 1800 }
```

The alternative for an idle model would be repeated status checks or an empty end of turn. Neither `type` nor `name` is yours to choose: they are always `wait_20261101` and `wait`.

**How long should one wait be allowed to last?** Set `max_wait_seconds` if you want a cap, or leave it out. Valid values are integers between `1` and `86400`, measured in seconds and applying to a single wait. The `1800` shown allows half an hour, and your application enforces it.

**What if the model has something to tell the user?** Let it. `claude-sonnet-5-6` need not call `wait` just because a call is open. It can give a progress report or answer a question and then end its turn. Keep your loop alive in that case, and send the result in a new `user` message when it arrives.

**What if another tool is risky?** Since the model stays active during the run, a payment or deploy call can arrive ahead of the approval or check it depends on. Put that precondition in your own code, and don't trust the model's interpretation of a tool result to hold the step back.